The IB Terminology Reference is the file `references/ib-terminology.md` in the ib-check-deck skill, which belongs to the pitch-agent plugin in Anthropic's GitHub repository anthropics/financial-services. IB stands for investment banking. The file has three parts: a table that pairs casual wording with professional replacements, a list of language patterns to avoid, and a set of preferred phrasing patterns for investment banking materials.